A job that runs for a long time in the background, with nobody waiting on frequent status messages, matches a particular strength. Such asynchronous tasks are ones Claude Fable 5.2 handles well, and Anthropic recommends the model for them. In interactive settings, where updates matter most, developers can prompt Claude Fable 5.2 to communicate more, though runs of several tool calls between updates should still be expected.